A student's portfolio site has a flat white page behind everything, and it feels empty. Before asking Claude to rework it, he wants to know which techniques he could request.

Five are listed in the `<use_creative_backgrounds>` block of `FRONTEND_AESTHETICS_GUIDE.md`, a prompt guide kept in Anthropic's archived repository `anthropics/riv2025-long-horizon-coding-agent-demo`. The block tells Claude to create, "Where relevant," distinctive backgrounds that establish atmosphere, and to avoid plain solid colors in favor of designed backgrounds that fit the context. It then names the methods:

```
Core techniques:
- Animated CSS gradients
- Layered pseudo-elements for depth
- Geometric patterns using CSS Grid
- SVG patterns for scalable textures
- Parallax effects with fixed positioning
```

The condition "Where relevant" means the instruction isn't a rule for every screen. For his landing page, the student could ask for an SVG pattern as a scalable texture.